**My Wi-Fi drops for a moment and Claude Code sits there long after it's back. Why?**

*I work on a flaky connection. The network returns, my browser loads pages again, and Claude Code seems to wait another half a minute before doing anything.*

Before version 2.1.359, Claude Code could retry as much as 40 seconds after the network came back. The 2.1.359 release of January 5, 2027 improved recovery from short network outages so that the retry happened within seconds of the connection returning. One condition applies: the faster retry was described for setups without hooks. If you have hooks configured in Claude Code, don't count on the quicker recovery. Check your version with `claude --version`.